So far Ingrid has tested her gardening-advice assistant with a generated clip that says "Hello, Claude." Now she wants real people to talk into a laptop microphone, and she wonders what extra work that brings.

The Claude Cookbook's ElevenLabs voice assistant notebook, written in Python, simulates user input with a text-to-speech clip in the same way. It names two audio challenges that a production assistant built with Claude and ElevenLabs must solve. The first is microphone input: recording in real time, with proper handling of audio formats and sample rates. The second is audio quality: converting between audio formats such as PCM and WAV while avoiding artifacts from encoding.

Ingrid can start from the Cookbook script `stream_voice_assistant_websocket.py`, which includes microphone recording with Enter-to-stop control and passes the recording to ElevenLabs speech-to-text before Claude replies.